**Can Claude Code keep chatting while a slow build runs, or am I stuck waiting?**

You aren't stuck. Claude Code can run a Bash command in the background, meaning it launches the command asynchronously and gets a background task ID back immediately. Each background task has its own unique ID, which is used to track the task and retrieve its output. While the process keeps executing, Claude Code is free to respond to your new prompts, so you can move on to other work in the same session. Whatever the command prints is written to a file, and Claude fetches that output with the Read tool.